# Four wrong assumptions about old MCP tunnel connect tokens

Teams that rotate the connect token of a Claude Enterprise MCP tunnel tend to slip on what happens to the previous credential. The connect token is the value that each tunnel client reads when it starts.

**"Any earlier revision is a safe fallback."** That stops being true at revocation. After the Owner revokes the old token, a revision that names an old Secret is off limits for rollback. Check which Secret a revision names before returning to it.

**"Every cluster has a Secret to delete."** Deletion applies to the clusters where you created a new Secret to hold the new token. In each of those, remove the Secret whose name you recorded from `tunnel.connectTokenSecret` before changing that value, and do it after the revocation. When a secrets tool writes the token, the procedure keeps the same Secret and restarts the pods by changing `tunnel.tokenVersion`.

**"The Owner needs the full token to revoke it."** A token is shown once, at creation. To revoke one, an Owner or Primary Owner opens the tunnel's page from **Organization settings > Tunnels** in claude.ai, matches the token by its partial **Token** value, and chooses **Revoke** from its three-dot menu. That click should wait until no install uses the token, because revocation disconnects an install that still does.

**"A failed Docker Compose switch always means putting the old token back."** The restore depends on timing. A Compose switch overwrites `data/connect-token` and starts a second tunnel client. If that client fails and you can't correct the cause immediately, run the **Store the new token** command again with the old token as input. If you can correct it right away, skip the restore. Either way, your secrets manager should hold the old token until it's revoked.